Counsel for a retailer is finalizing a website development agreement. The ownership wording looks clean, but he expects the agency to lean on AI tools and has no way to learn which parts it made that way.

For this, the `ip-clause-review` skill in Anthropic's claude-for-legal `ip-legal` plugin tells Claude to check three things: an AI-use disclosure obligation, a representation about the role of AI in the deliverables, and a mechanism to identify AI-assisted versus human-authored portions. If these are absent and AI-assisted creation is foreseeable (consulting, development, content creation, design), the skill rates the issue 🟠 High. Its reason is that the copyright status of AI-generated content is unsettled, and without disclosure the company won't know which portions are affected. It recommends adding an AI-use representation and a disclosure obligation, and attaches this tag:

`[review — copyright status of AI-generated works is an evolving area; verify against current Copyright Office guidance and case law]`